# Troubleshooting: a project returns 404 from the Claude Compliance API

**Symptom.** A call to one of the Compliance API's project endpoints fails with HTTP 404 and `error.type` set to `not_found_error`. The message depends on the endpoint. The project detail, attachments, and collaborators endpoints answer:

```text
No project is found with the provided id.
```

`DELETE /v1/compliance/apps/projects/{project_id}` answers:

```text
No project found with provided id, or it has already been deleted.
```

**Likely cause.** The project ID either does not exist or points to a project that has been deleted.

**A cause that is easy to miss.** The project may still exist. The Compliance API doesn't return every project in the new projects experience, so either message can come back for a live project. A 404 alone is therefore not enough evidence to record the project as deleted.

**Fix.** Turn to the Activity Feed, the Compliance API's record of events, listed through `GET /v1/compliance/activities`. Reconcile the ID against recent `claude_project_created` and `claude_project_deleted` activities. The feed goes on exposing a project's lifecycle events after the project has been removed, so a deleted project can still be traced there. A `claude_project_deleted` activity for the ID explains the 404.

**When the feed shows no deletion.** The absence of a `claude_project_deleted` activity does not show that the project survives. If your organization's retention policy deleted the project, the Activity Feed records no such activity. A project with a creation event, no deletion event, and a 404 could have been removed by retention policy, or could be one of the projects in the new projects experience that the API doesn't return.